Reviewing a teammate's pull request, a security engineer sees a proposal to save typing by allowing every subdomain of a vendor with one pattern. He asks whether that is harmless for an agent's API keys.

The road trip planner quickstart in anthropics/claude-quickstarts takes the stricter route. On Claude Managed Agents it configures two `networking.allowed_hosts` lists: the environment's, which controls what the sandbox can reach at all, and the vault credential's, which controls where the real secret may replace the placeholder that the agent holds. The quickstart lists exact hosts in both.

Its reason concerns the credential: a wildcard there would let the real key be substituted on a host that nobody meant to receive it. Naming each host exactly keeps substitution to the intended vendor.